Keisha is hired in January as a special education teacher, months after her US K-12 district moved its staff's Claude accounts into one organization. She asks the help desk whether she missed her chance, or whether someone has to rerun the move just for her.

Neither is the case. In a Claude for Teachers organization, the 30-day account migration deals with Claude accounts that already exist on the district's domain. Teachers who join later sign in with single sign-on (SSO), the login run through the district's identity provider, and land in the organization directly. Keisha shouldn't wait for an invitation email, because email invitations are disabled once automatic account creation is on. She also can't create a personal Claude account with her district email when the admin has turned on Restrict organization creation.